The TRES Finance Report Analysis Playbook, part of the tres-report-analyzer skill for Claude Code, gives each report a type code alongside its name. Ledger Reconciliation is `RECONCILIATION_LEDGER`, Asset Roll Forward is `ASSET_ROLL_FORWARD`, and Cost Basis Roll Forward is `COST_BASIS_ROLL_FORWARD`. Realized Gains & Losses carries the code `EXTENDED_RAW_TRANSACTIONS`. Among the balance reports, Asset Balances is `RAW_BALANCES`, Historical Balance Format is `HISTORICAL_BALANCE`, Asset Balances V2 is `RAW_BALANCES_V2`, and Asset Balances - Archives is `ARCHIVED_BALANCES`.